A communications coordinator at an animal shelter reviews the posts that volunteers draft. Before she adds a Claude plugin that promises confirmation steps in Bolta, she wants to know what is inside it and which kinds of action it covers.

Under "What's included", the "Bolta for Social Media checks" plugin lists a skill named bolta-checks. Its description opens with the instruction: "Ask the user before any Bolta action that is public, approved, turned down or final." That names four kinds of action. The check reaches beyond publishing, since approving something, turning it down and making it final each call for a question to the user too. For the coordinator, the skill tells Claude to ask her first when a volunteer's draft is to be approved or turned down in Bolta.